# Which Flashcards Mode Fits? A Decision Guide

The flashcards skill of the `law-student` plugin (Anthropic's anthropics/claude-for-legal repository) is run as `/law-student:flashcards` and picks its behavior from a flag. It sorts cards into buckets, groups that reflect how well each card is known.

**Do you need a full spaced-repetition (SRS) system?** This skill says that it is not one. It uses simple Leitner-style buckets that it considers good enough for studying and light enough to keep up, and its advice is direct: "If you want Anki, use Anki." Continue here if you are in chat and want a quick drill.

**Do you need new cards?** Choose `--generate`. Supply a subject (a class name or topic) and material to build from, which can be an outline path, notes, or the existing outline recorded in the plugin's CLAUDE.md. A card count target is optional, with 10-20 per session as the default. The cards land in `~/.claude/plugins/config/claude-for-legal/law-student/flashcards/[subject]/cards.md`.

**Do you want to study what is scheduled?** Choose `--drill`, which puts due and new cards first. For each one it presents the question, waits for your attempt, shows the answer, asks for your self-assessment, and adjusts the bucket and next review date.

**Do you want a fixed number of cards aimed at earlier misses?** Choose `--session <n>`. Saying "let's do 5 cards on Contracts" or running `/law-student:session Contracts 5 --flashcards` is the kind of request it serves. It consults the subject's `session_history` in `study-plan.yaml` when that file is present, ranks previously wrong cards ahead of due cards and due cards ahead of new ones, and runs them singly through the `--drill` flow.

**Do you just want to look through the deck?** `--review` displays it by bucket.

**Do you want to know where you stand?** `--stats` reports progress and flags stuck cards for verbal drill.